An audit of 700 files with a reader and a reviewer for each file calls for about 1,400 agents before anything is redone. In Claude Managed Agents (beta), a dynamic workflow run designed that way would be too large. The review can stay if the work is grouped: the system prompt tells the agent that writes the workflow to hand several files to each agent. Grouping like this is the recommended step any time a reviewed job could exceed the run's limit of 1,000.